**Our Jamf profile only sets an update policy. That can't affect anything else in Claude Desktop, right?**

It can. Any MDM profile or policy for Claude Desktop changes some device behaviors, even a profile that sets only app-behavior keys (such as update, restart, or proxy keys) and leaves the user's local configuration in place. The affected behaviors include:

- Sessions in Windows Subsystem for Linux (WSL), which are refused unless machine policy (`HKLM`) sets `disableWslSessions` to `false`.
- Shell commands in Code sessions, which reach no host where Claude Code's sandbox can run if the profile leaves the local configuration in place and the user left **Allowed egress hosts** at **Not set**.
- File downloads from an SSH host or WSL, where an unset `remoteFileDownloads` means `limited`.

These are not the only behaviors that change.